**What's the real exposure if a Claude Desktop Code session runs without its sandbox, and can I just block those machines?**

An unsandboxed shell command escapes three limits. It can connect to hosts that aren't in `allowedEgressHosts`, modify files outside `allowedWorkspaceFolders`, and read files beyond the session's working directories.

You have two ways to prevent that. For devices where the sandbox can't run, such as Windows devices, where Claude Code doesn't sandbox shell commands, turn off Code in the configuration you deploy to them. For SSH hosts, you can refuse any session in which the sandbox from your policy is unable to start, rather than letting the remote session continue unsandboxed.